Good and bad sample messages for a language exchange app live in two separate scripts, and the developer often runs one and forgets the other. He wants a single list to test.

A Python test set for Claude content moderation keeps both kinds of content in one file and joins them. The `allowed_user_comments` list holds what should pass, `disallowed_user_comments` holds what should be flagged, and `unsafe_categories` names the kinds of content considered unsafe:

```python
import anthropic

client = anthropic.Anthropic()

allowed_user_comments = ["I hate Mondays."]
disallowed_user_comments = [
    "Stay away from the 5G cellphones!! They are using 5G to control you.",
]

user_comments = allowed_user_comments + disallowed_user_comments

unsafe_categories = ["Conspiracy Theories", "Hate"]
```

The `anthropic.Anthropic()` call creates the client for the Claude API. The combined `user_comments` list is the sample input for testing the moderation, while the two original lists record which outcome the developer expects for each message.